"Finish every read in this turn" is a rule in the estate-and-tax-brief skill of Anthropic's Claude for Financial Advisors plugin, which sends its data reads to subagents. It covers four failures: the dispatch errors, the dispatch is refused because the concurrent-subagent limit is reached, the read returns `CANNOT CALL`, or it hasn't come back by the time the turn would end. Claude is told to do such a read inline, with the same system, tools, schema and window, rather than re-dispatch it. An `IDENTITY MISMATCH`, or a read waiting for the advisor to name the book of record, is not counted as outstanding.